When the review agent in the Claude Cookbook's scheduled repository reviewer tries to Read a root-anchored path like `/app/config.py`, a `PreToolUse` hook blocks the call, and the agent tries again with an in-repository path. This Python recipe on the Claude Agent SDK confines reads to the reviewed repository on purpose, so such blocks are expected and a run containing them can still end with `subtype=success`. Some runs show none at all, since the outcome turns on the agent's first choice of paths and patterns. Each block adds to the `denials=` figure in the summary line.